**Review comments on a team runbook for MCP errors in Claude Code**

**Draft line 1:** "For `claude.ai rejected the session token`, type `/mcp reconnect <server>` and confirm it succeeds."

Please reorder this. `/login` has to come first and the reconnect second, since reconnecting earlier leaves the claude.ai connector unchanged. The success check is also unreliable, because the typed command reports a successful reconnect while the token remains rejected. The **Reconnect** option in the `/mcp` panel would say `your claude.ai session token was rejected`.

**Draft line 2:** "For `rejected the credential from its headersHelper`, retry the call."

By the time that message appears, Claude Code has rerun the `headersHelper` script and retried the call once. The step should be to verify that the helper returns a credential the remote MCP server accepts, then reconnect from `/mcp`, which runs the helper again. The message also mentions using `/mcp` to authenticate if the server also uses OAuth.

**Draft line 3:** "For `rejected the Authorization header in its config`, reconnect."

A step is missing. This server uses a static `Authorization` header, so the value must be updated where the server is configured before reconnecting from `/mcp`.

**Draft line 4:** "After an `insufficient_scope` refusal, re-authenticating always requests the scope the server named."

That holds only when neither `oauth.scopes` nor `authServerMetadataUrl` is set for the server. If either is set, Claude Code requests that setting's scopes. Add a note that a missing scope can be added to `oauth.scopes`.